A veterinary clinic's scheduling assistant keeps a note file for each pet. Midway through a job, the agent wrote two new notes and deleted an outdated one, and then the developer canceled the process to patch the machine. Afterward the new notes were saved, but the outdated one was still there.

That outcome is how a self-hosted sandbox worker in Claude Managed Agents (beta) behaves. The worker is the process on your host that runs a session. Canceling it mid-session makes it shut the session down before exiting, just as a session stop does. When memory stores are attached, this teardown uploads new and changed files and removes the store directories. Deletions are not sent, though. A memory that the agent deleted remains in the store unless an earlier sync had already deleted it there.